**16 keys, 64 characters, 512 characters**

A platform planning which key-value pairs to attach to a Claude API user profile has room for at most 16 keys, with a key no longer than 64 characters and a value no longer than 512. A user profile is the record of an entity the platform serves. These numbers are the caps on the `metadata` body parameter of Update User Profile, the beta endpoint at `POST /v1/user_profiles/{user_profile_id}`.